**Support reply: one agent batches too little, another batches dependent steps**

Hello, and thanks for describing both agents. You asked whether running on Claude Models on Google Cloud (Google managed) limits parallel tool use, meaning several tool calls in one Claude response. Through the Messages API the feature is Available there for all models. It has the same status on the Claude API, Claude Platform on AWS, Claude Models on Google Cloud (Anthropic managed), Amazon Bedrock, Amazon Bedrock (bedrock-runtime) and Microsoft Foundry.

**Your file-reading agent** makes one call at a time even though its results are already grouped in one user message. Default prompting might not be sufficient, so try the stronger system prompt for Claude 4 and later models. It goes in `<use_parallel_tool_calls>` tags and tells Claude to "invoke all relevant tools simultaneously rather than sequentially" for independent operations and to "Prioritize calling tools in parallel whenever possible."

**Your deployment agent** sometimes receives a build call and a publish call in the same turn. Add this to its system prompt: "Only batch tool calls that are independent of each other." It makes such batches less frequent, so your code should still handle them.

Since these custom tools depend on order, running the batch one call at a time and halting at the first failure is valid. Each call you skip still needs a `tool_result` block with `is_error: true`. Should you run the batch concurrently and see publish fail because build was unfinished, also return `is_error: true`, this time with the natural error message. Claude then issues that call again on the next turn.